**Mocking a Claude Messages API response in unit tests**

*I'm stubbing the API in my tests. Could someone show a realistic response body so that my fake has the right keys?*

Here is a response from `claude-opus-5-6`:

```json
{
  "id": "msg_01XFDUDYJgAACzvnptvVoYEL",
  "type": "message",
  "role": "assistant",
  "content": [{"type": "text", "text": "Hello!"}],
  "model": "claude-opus-5-6",
  "stop_reason": "end_turn",
  "stop_sequence": null,
  "usage": {"input_tokens": 12, "output_tokens": 6}
}
```

Token counts sit inside `usage`, split into `input_tokens` and `output_tokens`. Beside it are `stop_reason`, here `"end_turn"`, and `stop_sequence`, here `null`. The remaining keys are `id`, `type`, `role`, `model` and `content`, which is an array of blocks. If you also mock a refusal, where `stop_reason` is `"refusal"`, add a `stop_details` object, since such responses include one on every model.